If the Security posture page in claude.ai declines to save a new attestation for a control, one possible reason is an older written answer that the page is protecting. That answer was saved before data-handling settings that block comments applied to the organization, as those of a HIPAA-ready Enterprise plan can. Anthropic still stores it, but the page keeps it out of view. The refusal is usual rather than certain, and what it guards is called a hidden comment.